Because enabling HIPAA readiness on Claude Models on Google Cloud (Anthropic managed) affects the whole organization and administrators can't reverse it, the review has to come first. Two items need checking: the feature eligibility table, and the account of what HIPAA readiness does not cover. Questions about requirements, about which features are covered, and about points to confirm with your Anthropic account representative are answered at `trust.anthropic.com/resources`, in the HIPAA Implementation Guide.